**Q: Half of my prep is remembering the human side, like who changed jobs or who sounded unhappy last time. Does the `/pre-meeting` doc cover any of that?**

Section 2, Relationship Signals, is set aside for it. The `/pre-meeting` template in Anthropic's Claude for Financial Advisors plugin records three things there: anything suggesting concern or dissatisfaction; life events and upcoming personal dates, such as birthdays, anniversaries, family milestones, health, a job change or a home purchase; and proactive personal talking points. The template's sample talking point is "kid swimming for Stanford — ask about the meet". Each entry carries its source, for example a meeting date or ID from the meeting-intelligence tool, or a CRM field. Concerns and life events read "none noted" when there are none.